An IT technician is preparing laptops for a group of new hires who will write Go with Claude Code. She has been asked to get the machines ready for Go language support and needs to know what to install and what setting people tend to need afterward.

The plugin involved is gopls-lsp, from Anthropic's claude-plugins-official repository, which provides a Go language server for Claude Code and supports `.go` files. Its README gives two setup steps. First, install gopls, the Go language server, using the Go toolchain:

```bash
go install golang.org/x/tools/gopls@latest
```

Second, make sure that `$GOPATH/bin` (or `$HOME/go/bin`) is in the PATH, the list of directories the shell searches for programs.

Her checklist for each laptop therefore has two lines: run the `go install` command above, then check that one of those two directories appears in the PATH.